**Can I try Claude's schema-following JSON from the terminal with the `ant` CLI?**

Yes. JSON outputs, the structured outputs feature that sets the format of Claude's response, work through `ant messages create`. Pass it a YAML body, for example with a heredoc, containing `model`, `max_tokens`, `messages` and `output_config`. Under `output_config`, `format` needs `type: json_schema` and a `schema`.

```bash
ant messages create <<'YAML'
model: claude-opus-5-6
max_tokens: 1024
messages:
  - role: user
    content: >-
      Extract the name and email from this note: John Smith
      (john@example.com) wants a demo.
output_config:
  format:
    type: json_schema
    schema:
      type: object
      properties:
        name: {type: string}
        email: {type: string}
      required: [name, email]
      additionalProperties: false
YAML
```

The JSON comes back in the response's text content block.